To share a specialist agent with a team in Claude Code, its markdown file goes in the project-level directory `.claude/agents/`. To have it available across all of one user's projects, the file belongs in the user-level directory `~/.claude/agents/`. An agent defined this way has a system prompt and tool permissions of its own, plus an optional model choice, and Anthropic calls it a custom subagent.